**Design note: configuring a repository-maintenance agent on Claude Managed Agents**

This note records four configuration choices for an agent that works on a GitHub repository through Claude Managed Agents sessions. All four capabilities arrived on August 7, 2026.

*Skills.* We keep the agent's skills in the repository it works on. When a session mounts a repository, the skills in that repository's root `.claude/skills` directory are discovered automatically at session start, and the agent can use them for that session. Our skills therefore go in `.claude/skills` at the top level of the repository.

*Spending.* Each session gets a budget, a hard cap on what the session can spend, priced at public list rates. The amount is written in cents, so "500" means $5. On reaching the cap, a session starts no new model requests and pauses with the stop reason `budget_reached`. Our operator resumes it by changing the budget or removing it. A deployment accepts the same budget and applies it to each session that it starts, so the cap is per session there as well.

*Strategic guidance.* The session has an advisor, a model that the session's primary thread can consult in the middle of a turn. We add a `{"type": "advisor"}` entry to the agent's multiagent roster and name the `model` to consult. The advisor has to be at least as capable as the agent's own model.

*Inference location.* The `inference_geo` setting controls where model inference runs, which is the data residency control for an agent. It belongs inside the `model` object at agent creation. A single session can override the agent's value when it needs a different one.